**Q: We keep our Anthropic Python SDK current with minor and patch updates, so I figured we pick up each new Claude API version automatically. Is that how it works?**

That assumption is mistaken. Each Claude API request uses an API version, and the Anthropic Python SDK ties it to the package's major version: your requests use whichever API version was current when that major version was released. Minor and patch updates keep you on the same major version, so they keep you on the same API version too. You move to a new API version by upgrading the `anthropic` package to a new major version. To adopt API version `2026-10-21`, for instance, you upgrade to SDK version 2.0.0, the first release that uses it.